**`request_status` on Claude Code's API request event**

`request_status` is an attribute of the OpenTelemetry event `claude_code.api_request` that requires Claude Code v2.1.349 or later. It is `"cancelled"` if Claude Code stopped reading the response and `"failed"` if the response stream broke. In every other case the attribute is absent. When it holds either value, the event's `output_tokens` count can be an estimate.